The finance director of a consultancy is preparing a board note and wants a published figure for how much more a whole team gets done once AI is part of client delivery. JAKALA, the Milan-headquartered data and AI company with more than 3,600 people, has reported one. In Anthropic's case study, JAKALA's overall team productivity is up about 30 percent with its hybrid agent model.

That model pairs Claude-based agents with people. Each major client account runs specialized Performance Agents for areas such as search and shopping, programmatic and social platforms. They reason over account data and propose actions, while a human pod reviews, approves and executes. The director should cite the number as an approximate figure from JAKALA's own experience, reported in that case study, and note its companion finding: senior strategists now spend the majority of their time on strategic and advisory work.